# Worked example: one agency, three operating systems, Claude Desktop on Claude for Government

An agency runs Windows laptops, Macs, and a few Linux workstations. Its administrator plans to deliver both the Claude Desktop installer and the Claude for Government configuration through the agency's device management system. The settings are nearly the same everywhere, but each platform reads them from its own location.

**Windows.** The app reads named string (`REG_SZ`) values under `HKLM\SOFTWARE\Policies\Claude`. The administrator picks Intune, though Group Policy or any tool that writes machine policy also works.

```text
[HKEY_LOCAL_MACHINE\SOFTWARE\Policies\Claude]
"bootstrapUrl"="https://<claude-for-government-host>/gateway-api/user/bootstrap"
"disableDeploymentModeChooser"="true"
"deploymentMode"="3p"
```

These staff will use Cowork, Claude Desktop's agentic workspace, so the laptops also need the **Virtual Machine Platform** Windows optional feature.

**macOS.** Managed preferences live in the `com.anthropic.claudefordesktop` domain. The administrator puts all three keys in a single profile and installs it as a machine profile covering the whole computer, not one account. Each key follows this pattern:

```xml
<key>deploymentMode</key>
<string>3p</string>
```

**Linux.** The workstations run a Claude Desktop version older than 4.16336.0, so `/etc/claude-desktop/managed-settings.json` gets only two top-level keys for now:

```json
{
  "bootstrapUrl": "https://<claude-for-government-host>/gateway-api/user/bootstrap",
  "disableDeploymentModeChooser": true
}
```

Including `deploymentMode` at this point would be a mistake, since older versions raise an error on unfamiliar keys in this file. The administrator schedules `"deploymentMode": "3p"` for each workstation after it reaches 4.16336.0 or later.